**How-to: enable the egress gateway in a Docker Compose stack**

This procedure applies to self-hosted Claude Managed Agents running on Docker Compose. It switches on `cma-egress`, the egress gateway, a proxy from the release archive that is placed between your sandboxes and the internet. The gateway does not run by default, and your server accepts environment variable credentials only while it is on.

1. Write down every host that your agents' commands contact, download hosts included. With the gateway running, sandboxes have no other route to the internet, and the gateway connects only to the names in the server's `egress.allowed_hostnames` setting. Entries must be exact public hostnames, and wildcards are not allowed.

2. If your sandbox image is one that you built yourself, launch the worker through `cma-with-egress`.

3. Go to the directory containing `docker-compose.yml` and run:

```bash
echo 'CMA_EGRESS__ALLOWED_HOSTNAMES=api.github.com' >> .env
echo 'COMPOSE_FILE=docker-compose.yml:docker-compose.egress.yml' >> .env
docker compose up --build -d
```

The first line sets the permitted hosts, and several hosts are separated by commas. The second makes Compose load the gateway's file together with the main one. The third starts the stack.

Three details affect whether those lines take effect as intended. An extra Compose file that you already use has to be appended to the `COMPOSE_FILE` line. A `COMPOSE_FILE` variable set in your shell wins over the value in `.env`, so unset it before starting. Finally, `docker-compose.egress.yml` supplies the server's remaining `egress` settings, which is why `compose.config.yaml` should not be given an `egress` section.